**Worked example: a TODO summarizer with the Claude Agent SDK in TypeScript**

This program asks an agent to summarize the open TODOs in a repository and prints the summary.

```typescript
import { query } from "@anthropic-ai/claude-agent-sdk";

for await (const message of query({
  prompt: "Summarize the open TODOs in this repo",
  options: {
    model: "claude-sonnet-5",
    allowedTools: ["Read", "Glob", "Grep"],
    maxTurns: 8,
    cwd: "/path/to/repo",
  },
})) {
  if (message.type === "result" && message.subtype === "success" && !message.is_error) {
    console.log(message.result);
  }
}
```

The `options` value passed to `query()` has the type `Options`, whose Python counterpart is `ClaudeAgentOptions`. All of its fields are optional, and this program uses four:

- `model` chooses the model, here `claude-sonnet-5`.
- `allowedTools` pre-approves `Read`, `Glob` and `Grep`.
- `maxTurns` caps the session at 8 turns.
- `cwd` sets the working directory, so replace `/path/to/repo` with one of your own projects.

The name `allowedTools` is easy to misread. Listing three tools approves those three in advance, but it does not remove the others: tools that are missing from the list remain available to the agent.

The `for await` loop receives the session's messages. The `if` statement checks three things before printing: the message's `type` is `"result"`, its `subtype` is `"success"`, and `is_error` is false. Once a message passes those checks, `message.result` holds the summary. In Python, `allowedTools` is spelled `allowed_tools` and `maxTurns` is spelled `max_turns`, while `model` and `cwd` keep their names.